Once a coordinating agent in Claude Managed Agents (beta) is allowed to start dynamic workflow runs, its sessions should carry a cost limit. The limit is set per session at creation, not in the agent's `multiagent` block. Watch the unit when choosing a figure, because amounts are in cents: `"500"` is $5 and `"2500"` is $25. The parameter is `budget` on `sessions.create()`, shown here in the Python SDK for a coordinator named `orchestrator` and an environment named `env`:

```python
client.beta.sessions.create(
    agent=orchestrator.id,
    environment_id=env.id,
    async_tools={"type": "enabled"},
    budget={"type": "limit",
            "max_list_cost": {"amount": "2500", "currency": "USD"}},
)
```